The starting prompt for building a voice profile in Claude Cowork is one sentence:

```
Read my sent messages and tell me about my tone and writing style.
```

It works for two reasons. A short, open request produces a fast first read on the person's voice, which can be sharpened afterward. It also points Claude at what the person actually sent, not a curated best-of, so the profile catches real habits.